`allowed_hosts` is a setting of `limited` networking in a Claude Managed Agents (beta) environment. Its reach includes two agent tools: when networking is `limited`, `allowed_hosts` also applies to `web_search` and `web_fetch`. The other cases behave differently. An environment with `unrestricted` networking does not limit those two tools, and neither does a self-hosted environment (`type: "self_hosted"`).